Changing an agent's instructions deep into a long-running session without losing prompt cache hits, and caching a prompt of only 1,024 tokens, were both possible on the model Anthropic released on May 28, 2026. New instructions could go into the `messages` array as a mid-conversation system message (`role: "system"`, after a user turn, within the placement rules). The 1,024-token minimum cacheable length sat below the minimum on Claude Opus 4.7. The model with both of these prompt caching changes was Claude Opus 4.8.